# A Working Session with the claude-desktop-buddy Pet

claude-desktop-buddy is the ESP32 desk pet that Anthropic built as an example of hardware connected to the Claude desktop apps. It lives off permission approvals and interaction with Claude. This sequence follows one session in order.

**Before work.** With nothing happening, the pet sleeps. Its screen turns itself off after 30 seconds without interaction, and pressing any button brings it back.

**Choosing a companion.** Holding button A, on the front, opens the menu. The "next pet" entry steps through eighteen ASCII pets and shows a counter. Every pet has the same seven animations: sleep, idle, busy, attention, celebrate, dizzy and heart. The selection persists to NVS (non-volatile storage).

**Sessions start.** The pet wakes. A tap on A moves to the next screen. Button B, on the right side, scrolls the transcript on the normal screen and advances the page on the Pet and Info screens.

**An approval arrives.** The pet becomes visibly impatient while the prompt waits, and the screen stays lit for as long as the prompt is up, ignoring the 30-second timeout. Both buttons change meaning here: A approves and B denies, so the decision is made on the device.

**A break.** Placing the stick face-down puts the pet into a nap, which refills its energy. Shaking the stick makes it dizzy.

**Finishing.** A short press on the Power button, at the left, toggles the screen off. Holding Power for about 6 seconds performs a hard power off.